**Runbook: finding Compliance Access Keys stuck on a retired scope**

*Purpose.* Locate keys that can no longer read effective organization settings in the Claude Compliance API, and replace them.

*Background.* Until June 30, 2026, the settings endpoint required a scope of its own, `read:compliance_org_settings`. That scope was retired, and it can't be selected or granted at key creation anymore. A key carrying nothing else receives 403 Forbidden.

**Step 1: Get a working key.** You need a Compliance Access Key with `read:compliance_org_data`; any key lacking it is refused with 403.

**Step 2: Read the key list.** The settings response includes an `api_keys` array. This command filters it with `jq`:

```bash
curl --fail-with-body -sS \
  "https://api.anthropic.com/v1/compliance/organizations/91012d09-e48b-438e-a489-1bebfd8fa6f9/settings" \
  -H "x-api-key: $ANTHROPIC_COMPLIANCE_ACCESS_KEY" \
  -H "anthropic-version: 2026-10-21" \
  | jq '.api_keys[] | select(.scopes == ["read:compliance_org_settings"])'
```

One call is enough, since the array holds every key configured for the parent organization and is the same whichever linked organization you name. The exception is calling with a key for one organization, which shows that organization's keys alone.

**Step 3: Sort the matches.** Keys with only the retired scope stay listed for audit and cleanup even though the scope grants nothing. Deactivated keys stay too, marked `is_active: false`, so check that flag to tell which matches are still active.

**Step 4: Find an owner.** An entry offers `type` (`compliance_api_key`), `id`, `name`, `scopes`, `is_active`, `created_at`, `expires_at`, and `created_by_id`. The last is the creating user's ID but can be `null`, in which case `name` is your remaining clue. No entry includes the secret, so you can't match keys to deployed jobs by comparing secret values from this list.

**Step 5: Replace.** Create a new Compliance Access Key with `read:compliance_org_data` and move the job to it.